**Remove colors**

**Remove colors** is the setting in the Claude Desktop app that clears a Claude Code mod's colors when they stay on the Code tab. It is the last of three steps. First turn off the mod, because a mod that's still on can set its colors again. Next, start a new local session in the Code tab. If the colors are still there, open **Settings** from the Code tab, search for `code appearance`, open the result, and select **Remove colors**.